**The three kinds of data in an Enterprise Frontier Safeguards bucket**

Enterprise Frontier Safeguards (EFS), which is in beta, uses customer-owned storage: a bucket in your own cloud account. Three categories of data can go into it. They differ in who can read them and in what happens when Anthropic can't write to the bucket.

*Sealed Safety Data* is made up of prompts, responses, and model reasoning, encrypted in Anthropic's format. Its purpose is automated safety monitoring. Owning the bucket doesn't make it readable: your team can't read Sealed Safety Data even in storage that belongs to you.

*Transcripts* are copies of your prompts and responses, and Anthropic writes them in a form your team can read. They might cover requests that never lead to a Safety Case, so plan who can read the bucket.

*Safety Correspondence* is the collective name for Safety Cases, Safety Notices, and your Safety Case Responses. Your team can read it, and so can Anthropic. It never contains your prompts or responses. A Safety Case instead carries identifiers and details such as its status, timestamps, policy categories, any enforcement action taken, and references to the related Transcripts.

Prompt and response content therefore appears in two of the three categories. It is encrypted in Sealed Safety Data and readable in Transcripts. A reviewer who wants to see the text behind a Safety Case won't find it in the case itself, and needs the Transcripts that the case references.